**Q: My manager picked Bedrock for our self-hosted Claude Managed Agents, and I told him we'd keep every feature. Was I wrong?**

Partly. With `inference.provider` set to `bedrock`, neither `web_search` nor `web_fetch` is supported. Agents that list them run without them, and no error tells you so. A custom tool or an MCP server can provide web access instead.

Fast mode (`speed` set to `"fast"` on an agent) is off by default. If Bedrock serves a model in fast mode, you enable it by setting `fast_supported` to `true` in that model's entry.

Async tools do work with `bedrock`, with one exception: in AWS GovCloud, leave out `async_tools` when you create a session. Region pinning with `inference_geo` and model fallback are also unavailable, because only `anthropic` supports them.